**Q: Cowork in Claude Desktop with the HIPAA configuration: covered? And where's the switch?**

It is covered, and the switch is in **Organization settings > Cowork**. When a Claude Enterprise organization has the HIPAA configuration applied, Cowork in Claude Desktop falls under its Business Associate Agreement (BAA) with Anthropic as Cowork (local mode), a session that runs on the member's own computer. It stays off until an Owner turns it on at that settings page.

Two limits apply. Without the HIPAA configuration, Cowork in Claude Desktop is available to use but isn't covered under the BAA. Cowork in the cloud, which members start on the web or in the Claude mobile app, isn't available while the configuration is applied.